**UST and Physical AI**

UST is a global digital transformation company. Its clients are banks, telecoms, healthcare organizations, and manufacturers, and it both builds their technology and runs it. Its assignments include problems that sit where software meets the physical world. Silicon validation, network operations, and claims processing are three examples.

The customer case study about UST on claude.com, titled "Strengthening the foundations of global infrastructure," explains how such work has been kept dependable. Historically, it says, reliability and safety in these areas have rested on manual test scripting and specialist review. UST is placing Claude inside these high-stakes engineering environments.

According to the case study, the adoption followed an order. UST proved Claude within its own engineering organization first. It now embeds Claude in the systems that it builds and operates for clients.

The case study ties this work to the idea of *physical AI*, which it defines as intelligence built into the equipment and engineering processes that produce the things people use. It said that UST was bringing Claude to physical AI through the partnership.

People are part of the same effort. As reported in the case study, UST was training 20,000 of its associates on Claude worldwide, a group made up of engineers, architects, consultants, and industry specialists. The company was also forming specialized teams whose job is to deploy Claude for UST's clients.